`StopFailure` is a hook event in Claude Code, Anthropic's agentic coding tool for the terminal, and it was added in version 2.1.78. It fires when a turn ends because of an API error. The changelog gives a rate limit and an authentication failure as examples of such errors, and its list is open-ended, ending in "etc."